Picking a length cap for every crossword clue feels like a chore to the developer of a puzzle generator written in Java. He has learned that `JsonMissing.of()`, given to a builder method in the Anthropic Java SDK, forcibly omits a required parameter, and he plans to drop the cap and the model name that way.

Neither can be dropped from a Messages request. If `maxTokens` or `model` is omitted, the call throws an exception, and this holds for `create()` and for `createStreaming()` alike, so switching to streaming changes nothing. `JsonMissing.of()` works for only some required parameters, and these two aren't among them. The generator has to supply real values for both:

```java
import com.anthropic.models.messages.MessageCreateParams;
import com.anthropic.models.messages.Model;

MessageCreateParams params = MessageCreateParams.builder()
    .model(Model.CLAUDE_OPUS_5_6)
    .maxTokens(1024L)
    .addUserMessage("Write a crossword clue for LANTERN")
    .build();
```